**Q: No extra fee for Auto in Claude Enterprise, right?**

Right. There is no additional charge for using Auto, the model router that Anthropic made available in beta for Claude Enterprise on December 14, 2026. Each chat session is billed at the standard rate for whichever model Auto picks. The router chooses among Claude Haiku 5.5, Sonnet 5.5 and Opus 5.5, so a session routed to Haiku 5.5 is billed at the standard Haiku 5.5 rate, and a session routed to Opus 5.5 is billed at the standard Opus 5.5 rate.